Yusuf, a platform engineer at an online bookstore, is asked to let Claude reach the company's data tools directly. He needs to know which kinds of systems are worth wiring up and where the setup lives.

Anthropic's Data Analyst plugin (anthropics/knowledge-work-plugins) works best when connected to data infrastructure through MCP servers, which enable direct data access. They are configured in `.mcp.json` or in Claude Code settings. The plugin's README suggests adding servers for six categories:

- Data warehouse: Snowflake, Databricks, BigQuery, Definite or any SQL-compatible database
- Analytics/BI: Amplitude, Looker, Tableau or similar
- Notebooks: Jupyter, Hex or similar
- Spreadsheets: Google Sheets, Excel
- Data orchestration: Airflow, dbt, Dagster, Prefect
- Data ingestion: Fivetran, Airbyte, Stitch

To check which tools are connected, the README points to the plugin's `CONNECTORS.md`.